One developer's Model Context Protocol (MCP) server has grown to a very long run of tools, all presented side by side. He fakes a hierarchy by putting prefixes in the names, and he wonders whether the project is thinking about better ways to arrange them.

The MCP Progressive Disclosure working group is looking at that question. It explores how MCP primitives might be organized beyond flat lists. The focus is stated as exploration, so it describes a direction under study. Tapan Chugh and Sam Morrow are the leads, and the Discord channel is `#progressive-disclosure-wg`. As with all MCP working groups, it runs under a charter that sets its scope, leads, and operations.